**Legacy zero data retention across Claude Opus 4.8, Claude Opus 5 and Claude Fable 5.2**

Legacy ZDR, short for legacy zero data retention, is an arrangement under which both Claude Opus 4.8 and Claude Opus 5 can be used. Claude Fable 5.2 is different: it needs 30-day data retention and is unavailable under Legacy ZDR without express authorization from Anthropic. An organization with that arrangement therefore has one task ahead of all other migration work, whichever of the two Opus models it is leaving. It either enables 30-day retention for the workspace or confirms eligibility with its Anthropic account team.